Say an agent should begin a fresh Managed Agents session every night. You can't declare the session as a resource with the Anthropic Terraform provider, and feeding Terraform outputs to the SDK's session-creation method isn't the recommended route for recurring starts. When the requirement is a schedule, the feature to reach for is a scheduled deployment.